# Design note: deriving Claude Console labels from Admin API fields (Python, Amazon S3)

An internal dashboard for Enterprise Frontier Safeguards (EFS, in beta) should show the same label for a customer-owned Amazon S3 bucket that the Claude Console shows. The Console has six labels, while the Admin API field `status.type` has four values. Two more fields close the gap.

The Python SDK fetches one bucket with the same credentials that are used to set up customer-owned storage:

```python
client = anthropic.Anthropic()

storage = client.beta.organization.external_storage.retrieve(
    "estrg_01SDCCSbTxrXDpWc1phhtcfK"
)

print(f"status: {storage.status.type}")
```

Four labels come directly from the type:

- `pending_configuration` is Needs setup: registered, not yet activated.
- `available` is Ready: activated, with no workspace using it.
- `active` is Active: at least one workspace is set to use it.
- `draining` is Draining: unused now, but used earlier by at least one workspace.

**Failed last check** depends on `healthy`, which says whether the bucket passed its latest check. The `status` object carries `healthy`, along with `last_checked_at` (when that check ran), for `available`, `active`, and `draining`. A `false` value produces **Failed last check** only for `available` and `active`.

**Deleting** depends on `removal_started`, which a `draining` status includes. It is `true` once a delete has begun.

The dashboard's own helper encodes these rules:

```python
def console_label(status_type, healthy=None, removal_started=None):
    if status_type == "pending_configuration":
        return "Needs setup"
    if status_type == "draining":
        return "Deleting" if removal_started else "Draining"
    if healthy is False:
        return "Failed last check"
    return {"available": "Ready", "active": "Active"}[status_type]
```

The `draining` branch comes before the `healthy` test on purpose, because a draining bucket keeps its label even when it fails a check.